**Paging through a resource directory on an MCP server**

Directory contents arrive a page per run in the MCP Inspector CLI client. The first run names the directory with `--uri`, and each later run adds `--cursor` set to the `nextCursor` from the page before. The method that works this way is `resources/directory/read`. Reading a single resource also needs `--uri` and uses `resources/read`, while listing resources or templates (`resources/list`, `resources/templates/list`) takes no extra flags.

```bash
mcp-inspector --cli node build/index.js --method resources/directory/read --uri <uri>
```